**Tool calls dropped exactly as I predicted, but my Claude app's cost didn't move. Partial credit?**

It is a rejection. In an eval-driven cost-reduction search, a cost tie with the right mechanism is an edit that didn't bite: the behavior you predicted appeared, but the change is not cheaper beyond the registered margin, so it fails the cost-margin gate. The mirror case is rejected too. A cost win with the wrong mechanism, where the bill falls but the predicted cause is missing from the measurements, is an unexplained confound that will not survive contact with production. Adoption needs all three pre-registered gates to pass: quality band, cost margin and mechanism. Neither of these results meets that standard, so the incumbent configuration stays.